**Q: What kinds of assignments can I use to assess AI Fluency, and do I have to commit to just one?**

Claude Academy's Teaching AI Fluency course presents various types in the lesson "Designing assignments for AI Fluency," including these three. Outcome-based assignments center on a product, such as an improved AI output. Process-based assignments document the student's decisions, as an annotated chat log does. Reflection-based assignments, a learning journal for example, develop metacognitive awareness.

You aren't limited to one. The lesson's "Assignment Architecture" exercise asks you to consider whether to focus on outcome, process, reflection, or a combination of them, so a single focus and a mix are both open to you.